**Q: We call a hosted model and run nothing locally. A colleague told me that provider choice still counts as a supply chain question, and that Anthropic holds an ISO certification for AI. Correct?**

A: Your colleague is right on both points. In its phase on managing supply chain risks, Anthropic's "Zero Trust for AI Agents" guide advises organizations that are not running local LLMs (large language models) to consider where they are getting their services. The guide also states that Anthropic was one of the first AI companies to achieve the ISO 42001 certification for responsible AI.